Whether staff come to love an AI tool or abandon it almost always depends on whether someone showed them how to use it well, which is the case for early investment in training and shared prompts. Related advice for humanitarian organizations is to choose high-volume or high-cognitive-load tasks, where value appears fastest, and to keep humans involved wherever a person's safety or dignity is affected. The recommendations come from Nayid Orozco, who manages Claude at the humanitarian organization Prosper Global.